A regulatory floor for a Data Processing Agreement comes from primary law, so it should be stated only after the rule currently in force for each applicable regime has been researched and primary sources cited. The team's own positions have a different origin. Notice periods, breach timelines and acceptable/unacceptable floors are read from the `## DPA playbook` heading in `~/.claude/plugins/config/claude-for-legal/privacy-legal/CLAUDE.md`. Claude is given this division of authority by dpa-review, a skill in the privacy-legal plugin of Anthropic's claude-for-legal GitHub repository, for its clause-by-clause walk through the core terms.